**Design note: dividing the work in Phase 2 (Expansion) of a Claude rollout**

*Purpose.* Expansion turns pilot proof points into department-level adoption of Claude. The skill flywheel, in which personal expertise becomes organizational capability, starts in this phase. Skills are instructions that tell Claude how to do a task; plugins package skills with connectors, which link Claude to team tools.

*Admins and AI transformation teams* open access for the next wave of departments and onboard their champions, the adopters who lead their peers. They take the next tier of connectors through security and reconsider the governance posture (how freely skills and plugins move) in light of pilot evidence. Most organizations loosen it at this point. They also build self-service resources, create a tiered support path running champion → program team → Anthropic, and watch spend patterns so that controls can be adjusted.

*Champions* hold a skills workshop for their department, surface skills that teammates built, promote the best into the department plugin, and share wins across departments.

*Standing champion duties.* Newly onboarded champions take on the full role: building 2–3 starter skills for the team, helping audit workflows and generate use case ideas, posting what works and what doesn't in the champions channel, and curating the department's skills quarterly. They own and maintain departmental plugins, and they flag when a sub-team such as Demand Gen needs a plugin separate from Marketing's.

*Completion criteria.* Expansion is finished when all three hold:

1. No onboarded department lacks a maintained plugin with a named owner.
2. Each department has had its workshop, and most attendees built or adopted a skill.
3. A defined process carries connector and governance requests.